Claude admins, the administrators of an organization's Claude account, control which connectors, skills, and models its members can use. Claude for Google Workspace, the beta sidebar for Google Docs, Sheets, and Slides, inherits those settings from the Claude organization. Inside the sidebar, a user can choose among the same models that their plan offers in Claude. The model selector for making that choice sits at the bottom of the sidebar.